**The browser sends no mirrored header, yet the MCP server gets one**

When you call a tool from the MCP Inspector's web client on a modern 2026-07-28 connection, mirrored argument headers are absent from what the browser sends but still arrive at the server. The upstream request is issued by the Inspector's Node backend, which attaches them there. Mirroring is not limited to the web client, as the CLI and TUI perform it too. The headers are the `Mcp-Param-*` family, built from arguments that a tool annotates with `x-mcp-header`.